Kwame's nightly job copies thread records from agent sessions on Amazon Bedrock into a warehouse. For large sessions, he tried asking for "page 2" and "page 3" by number, and he also planned to step backward when a batch needed a retry.

List Session Threads, in Claude's beta Managed Agents API on Amazon Bedrock, pages by cursor. The optional `page` query parameter takes an opaque cursor, meaning a string that the caller passes along unchanged, copied from the `next_page` field of a previous response. Kwame leaves `page` off the first request and then sends each `next_page` value in the following one:

```
GET /anthropic/v1/sessions/{session_id}/threads
GET /anthropic/v1/sessions/{session_id}/threads?page=<next_page from the previous response>
```

Pagination is forward-only, so his job has to move through the results from start to end and cannot step backward.